**Q: Our sales team doesn't measure how often we beat each rival. Am I right that we can still use the battlecard header from the marketing plugin's competitive-brief skill?**

You're right. In the battlecard format of Anthropic's competitive-brief skill, the competitive win rate goes in the header only "if tracked." The header otherwise carries the competitor's name and logo and the date the card was last updated. A battlecard here is a one-page competitor reference for sales and marketing teams. Directly below the header comes the Quick Overview, which has four items: what the competitor does, stated in one sentence; who its target customer is; a summary of its pricing model; and its key recent developments.